**Q: Managed Agents tool events in OTel spans: what do they map to?**

Every tool use or tool result event in Claude Managed Agents becomes exactly one message part in the format of the OpenTelemetry GenAI conventions.

On the calling side, `agent.tool_use` and `agent.custom_tool_use` both become `tool_call`. `agent.mcp_tool_use` becomes `tool_call` as well, with the added field `anthropic_mcp_server_name`.

On the result side, four events share one part type, `tool_call_response`: `user.tool_result`, `user.custom_tool_result`, `agent.tool_result` and `agent.mcp_tool_result`. It makes no difference whether the event name begins with `user.` or `agent.`; all four results land in the span's message attributes under that same part type.